Keep the compaction summary out of logs and off the screen: it can contain secrets. A Go application using beta compaction on the Claude API may still want to know that a response included such a block. It can record the presence alone by walking the content that `client.Beta.Messages.New` returned, calling `AsAny()` on each block, and testing for the Anthropic Go SDK type `anthropic.BetaCompactionBlock`.

```go
compacted := false
for _, block := range resp.Content {
    if _, ok := block.AsAny().(anthropic.BetaCompactionBlock); ok {
        compacted = true
    }
}
```